Drawing on many fields at once used to mean finding a human expert in every single one of them, and under that condition one researcher could not question all that knowledge alone. An individual can now interrogate those fields, even "areas well out of the researcher’s wheelhouse," in the view of Sarah Kummerfeld of the Garvan Institute of Medical Research. Kummerfeld, the institute's Chief Scientific Officer, credited Claude with this change and told Anthropic it was making research more interdisciplinary.